**Where does my bearer token go when I update a workspace on Claude Platform on AWS?**

The example for that platform has no `Authorization: Bearer` header. It authenticates the Update Workspace call with AWS SigV4 request signing, which takes three curl options. `--aws-sigv4` names the Region and `aws-external-anthropic`, `--user` supplies the AWS access key ID and secret access key separated by a colon, and the `x-amz-security-token` header carries the AWS session token.

```bash
curl https://aws-external-anthropic.$AWS_REGION.api.aws/v1/organizations/workspaces/$WORKSPACE_ID \
    -H 'Content-Type: application/json' \
    -H 'anthropic-version: 2026-10-21' \
    --aws-sigv4 "aws:amz:$AWS_REGION:aws-external-anthropic" \
    --user "$AWS_ACCESS_KEY_ID:$AWS_SECRET_ACCESS_KEY" \
    -H "x-amz-security-token: $AWS_SESSION_TOKEN" \
    -H "anthropic-workspace-id: $ANTHROPIC_AWS_WORKSPACE_ID" \
    -d '{"name": "Workspace Name"}'
```

`$AWS_REGION` appears twice, once in the hostname and once in the signing string.